An integration engineer has the Android support chat working and now faces two neighboring jobs: working with the context of a customer engagement inside a Contact Center app, and automating Contact Center tasks from code. The Zoom plugin's `contact-center/android` skill, which covers the Zoom Contact Center SDK for Android, points to two other skills in the same plugin under the heading "Common Chains". For Contact Center app and engagement context, it chains to the `zoom-apps-sdk` skill at `../../zoom-apps-sdk/SKILL.md`. For Contact Center API automation, it chains to the `rest-api` skill at `../../rest-api/SKILL.md`. Her engagement question goes to the first, and her automation question goes to the second.